Polling is unnecessary for noticing that a cron-scheduled agent job in Claude Managed Agents (beta) has been paused or archived. An operations dashboard, for instance, can be told about the change by webhook. The same holds when a scheduled deployment is created, updated, unpaused or deleted, since every lifecycle change of that kind is sent as a webhook event. These events share the type prefix `deployment.`, written `deployment.*`.